**Question:** `ant auth status` shows me a file path like `~/.config/anthropic/configs/default.json`. Do I need to open that JSON in an editor to check or tweak a profile for the Claude Platform `ant` CLI?

**Answer:** You can skip the editor. The `ant` CLI has a group of `ant profile` subcommands that inspect and edit profile state directly. A profile is the name under which the CLI stores a sign-in, along with its organization and workspace. These three cover listing, reading and writing:

```bash
ant profile list
ant profile get --profile other-ws
ant profile set workspace_id wrkspc_01... --profile other-ws
```

`list` shows your profiles, `get` shows one profile's state, and `set` changes one key. Be aware that setting `workspace_id` doesn't rebind credentials that were already issued, so sign in again with `ant auth login` afterward.